**Our exported spans have long prompts cut short. Is there a size limit on an Anthropic telemetry destination that I can check from Terraform?**

Look at `traces.max_content_bytes` in the `anthropic_telemetry_destination` data source of the Anthropic Terraform provider. It is a read-only Number that gives the most bytes of content one exported span can contain. When content is longer, the API shortens it to this size before it delivers the span, so the cut happens ahead of delivery to your OTLP/HTTP endpoint.

A `null` value does not mean that content is unlimited. It means that only the API's maximum applies. Content here covers model prompts and responses, and tool inputs and outputs.